Code review on a bus operator's timetable assistant turned up a puzzle. Should the Ruby code write event names with a leading colon or as ordinary quoted text? The author had used quoted text everywhere, and `event.type == "agent.message"` was never true.

For Claude Managed Agents in the Anthropic Ruby SDK, the answer depends on direction. Fields on events received from a session are Symbols: `event.type` is compared with `:"agent.message"`, `evaluated_permission` with `:ask`, and `stop_reason.type` with `:requires_action`. Hashes going out through `send_` hold plain strings.

```ruby
# incoming: Symbols
case event.type
in :"agent.tool_use" | :"agent.mcp_tool_use"
  if event.evaluated_permission == :ask
    # outgoing: strings
    client.beta.sessions.events.send_(
      session.id,
      events: [{type: "user.tool_confirmation", tool_use_id: event.id, result: "deny"}]
    )
  end
else
  # ignore other event types
end
```

The fix in review was to change the comparison to `:"agent.message"` and leave the outgoing hashes as they were.